**Renaming a server in the middle of a support ticket**

A helpdesk bot reaches a ticketing system through the MCP connector, and Claude Sonnet 5.6 has rejected the server's name. Hundreds of conversations are open, and their histories contain calls made under the old name.

The fix starts with renaming the server in both `mcp_servers` and `tools`. For a running conversation, also update `server_name` in each `mcp_tool_use` block that the bot sends back. That step edits earlier turns, which returns errors by default on Claude Sonnet 5.6. So until each conversation ends, send the `thinking-binding-controls-2026-08-01` beta header and set `prefix_mismatch_behavior` to `"drop_block"`:

```json
{
  "thinking": {
    "type": "adaptive",
    "block_binding": { "prefix_mismatch_behavior": "drop_block" }
  }
}
```

The Messages API drops the failing thinking blocks and lists them in `input_transformations`. In the Java and PHP SDKs, the server list is `mcpServers` and the block field is `serverName`.